**A request that ends on an assistant message**

There is a Claude Messages API request whose `messages` list properly finishes with the `assistant` role and has no user message after it. That final message is an unmodified copy of the previous response's `content`, placed after the earlier conversation, and the `tools` match the previous request. Such a request lets Claude complete a turn whose server tools, such as web search, ran into the iteration limit. It is the continuation for `stop_reason: "pause_turn"` when Resumable Messages (beta) is not enabled.